**Finding one session among dozens**

Tomasz, a freelance web developer, has many Claude Code sessions going for different clients. To find the one about a bakery's checkout page, he scrolls through the list of sessions and unfolds each group by hand.

The agents view in Claude Code can filter for him. Version 2.1.287 (October 1, 2026) added an `n:<text>` filter that matches both session names and tasks, so he types:

```
n:checkout
```

That release also made a filter show matches inside collapsed sections, which removes the need to unfold groups first. In 2.1.287, pressing Enter opened the first match. One day later, version 2.1.288 (October 2, 2026) changed Enter for the `n:` filter to open the session whose name matches best instead of the top row, so the result depends on which version Tomasz runs.